After a reorganization at a hospital supply firm, Yuki has a stack of Claude projects whose department labels are out of date. She has their IDs in a file and wants a Go loop that shows each project's current labels and then corrects them.

The beta service `client.Beta.Organization.Apps.Projects.Tags` in the Anthropic Go SDK fits, since it reads and updates the tags of one Claude project at /v1/organizations/apps/projects/{claude_project_id}/tags. Inside the loop she writes:

```go
var query anthropic.BetaOrganizationAppProjectTagGetParams
before, err := client.Beta.Organization.Apps.Projects.Tags.Get(ctx, claudeProjectID, query)

// params is a filled-in anthropic.BetaOrganizationAppProjectTagUpdateParams
after, err := client.Beta.Organization.Apps.Projects.Tags.Update(ctx, claudeProjectID, params)
```

`Get` sends a GET request and `Update` sends a POST to the same path, each addressed by the `claudeProjectID` string. Both return `*anthropic.BetaProjectTags`, so Yuki can print `before` and `after` with a single function.